Sending more than 128 MB in one request to the Messages API or the Token Counting API on the native Claude API exceeds Anthropic's request size limit, which used to be 32 MB. The caller gets an error back in that case. Its status is 413, and its name is `request_too_large`.